**Our company has zero data retention turned on for Claude Code. Can we still link the Claude GitHub App to our Claude organization?**

No, that link is unavailable while zero data retention (ZDR) is enabled for Claude Code in your organization. The Claude GitHub App and your Claude organization can't be linked under that configuration. An attempt from Organization settings > Git providers in Claude may end in an error about GitHub organization ownership, but ownership isn't the cause. The block comes from ZDR itself. If your organization depends on GitHub linking, your Anthropic account team is the place to raise it, since they can discuss your ZDR configuration with you.